Real customer messages paired with their underlying intent help Claude route tickets that never ask a direct question. A complaint about waiting over two weeks for a package, for instance, might really be an order status inquiry, and Claude might mislabel it. For especially nuanced intents, spell out in the prompt what distinguishes each one, which lets Claude carry that distinction over to other tickets. These additions to a routing prompt, such as the one in Anthropic's `claude-haiku-5-5` example, address the edge case known as implicit requests.